**Tying grouped rows to the total (report-builder)**

The report-builder skill in Anthropic's Small Business plugin tells Claude to check, before delivering a report, that the grouped rows add up to the total. If they genuinely don't tie, the report should state the gap and its cause:

```
Sales by location sums to USD 41,900. Total sales is USD 43,200.
The USD 1,300 gap is unallocated invoices with no location set.
```

According to the skill, an owner who adds the columns and gets a different number stops trusting every later report, and naming the gap builds more trust than hiding it.